Copying only the loop of an aggregator-based streaming example into a new C# project leaves out its header. In the Claude API C# SDK, the example that builds a `MessageCreateParams`, collects events with a `MessageContentAggregator` and reads the final `Message` starts by importing three namespaces. One is the root `Anthropic` namespace, and the other two end in `Helpers` and `Models.Messages`:

```csharp
using Anthropic;
using Anthropic.Helpers;
using Anthropic.Models.Messages;
```